`transactionHash` filters a TRES Finance ledger URL to one or more transaction hashes, and setting it has a side effect: the dashboard ignores any date filter in the same link. Because of this, the tres-ledger-link skill in the TRES Finance plugin for Claude Code tells Claude to warn the user when their request contains both a hash and a date.